A spreadsheet with working formulas and a formatted presentation are two examples of the professional deliverables that Claude can hand back at the end of a task. Someone who wants that kind of finished output should look to Claude Cowork, the Claude Desktop feature for delegating multi-step work without using a terminal. All paid Claude plans include it (Pro, Max, Ultra, Team, Enterprise), on macOS, Windows and Linux (beta).